**Sharing a Claude for Legal artifact is limited to people inside our own company, correct?**

That's not correct. Anthropic says artifacts, the interactive tools such as trackers and dashboards that teams use in Claude, support collaboration both inside and outside the organization. A legal team can work on a Claude for Legal artifact with colleagues across the business, and it can also work on one with clients and partners. According to Anthropic, the sharing settings on these artifacts ensure privacy and support ethical walls between teams.